**Briefing: Anthropic's webinar "From Claude Code to an AI-native SDLC"**

*What it is.* "From Claude Code to an AI-native SDLC" is an Anthropic webinar available on demand. SDLC stands for software development lifecycle. The featured speakers are Louis Claxton, a Forward Deployed Engineer at Anthropic, and Reshmi Krishna, an Applied AI Leader at Anthropic.

*The problem it starts from.* The session addresses organizations whose engineers already use Claude Code. Anthropic's premise is that faster code still waits, and it names three places where the waiting happens: review queues, change boards and release windows.

*What the speakers present.* Anthropic's Applied AI team shares the path that it follows with enterprise engineering organizations. That path begins with an organization's first use of Claude Code. It ends with an AI-native process that runs in the organization's own environment and under the organization's own controls.

*How it locates the delay.* One of the webinar's lessons is how to find an organization's real bottleneck, meaning the point that actually holds work up. The method it teaches is to take one change and map it from idea to production. The map spans more than the writing of code, which fits the premise that code produced quickly still waits for review, for a change board and for a release window.